**We define a scheduled Managed Agents deployment in Terraform on Google Cloud. I assumed the AWS side has the same set of types, so I can copy it over, right?**

Not that part. With the Anthropic Terraform provider, the `anthropic_beta_deployment` resource, which calls a beta API, is usable on Claude Models on Google Cloud (Anthropic managed), but it isn't among the types you can use on Claude Platform on AWS.

Two data sources differ in the same direction: `anthropic_rate_limits` and `anthropic_workspace_rate_limits` are available on the Google Cloud platform and absent from what Claude Platform on AWS offers. Leave those three out of the AWS configuration. Types such as `anthropic_beta_agent` and the `anthropic_models` data source work on both.